Yolanda manages a small staffing office and wants her ranked leads on one page she can keep open while dialing, without losing the quick answer in chat.

The lead-triage skill in Anthropic's small-business plugin provides both. After the short chat answer, and never instead of it, Claude renders a triage board: an HTML artifact in the house style defined in `../../shared/artifact-style.md`. The board is a ranked table with each lead's composite score in mono type, an urgency status pill per row (good / warn / critical), and a talking-points line under each lead.

The board changes if the flat-score path fired, which happens when the highest and lowest composite scores differ by less than 10 points and the CRM has no signal to rank on. In that case the skill tells Claude to say so on the page and drop the pill colors to neutral.